**Files loaded by `demand-draft`**

The `demand-draft` skill in Anthropic's litigation-legal plugin (claude-for-legal repository) loads three context files:

```
~/.claude/plugins/config/claude-for-legal/litigation-legal/demand-letters/[slug]/intake.md
~/.claude/plugins/config/claude-for-legal/litigation-legal/CLAUDE.md
~/.claude/plugins/config/claude-for-legal/litigation-legal/matters/_log.yaml
```

The intake is required, and the skill refuses to proceed if it is missing. `CLAUDE.md` supplies demand-letter practice, including seed-doc paths, insurance-tender timing and the materiality threshold for matter creation, along with house style. The `_log.yaml` file is checked for existing related matters with the same counterparty so that a cross-link can be offered.